**tool_use deltas in Claude API streaming**

tool_use deltas are the incremental updates that the Claude API streams for a tool use block. They carry partial JSON strings for the `input` field, whereas text deltas are simple text updates. Delays may occur between tool_use streaming events, because the model emits one complete key-value pair at a time. The evaluation in the Claude Cookbook retrieval augmented generation (RAG) guide, published July 2, 2024, described the two kinds of delta this way.